The ECDSA curve requirement for MCP tunnels in Claude Enterprise limits your own certificates to three named curves: P-256, P-384, and P-521. The list is the same in both places where ECDSA can appear. It applies to the key of your certificate authority (CA), and it applies to the key of a server certificate when you are the one who issues it. For a new CA, P-384 is the curve to use.